Delete Skill is the Claude API endpoint that removes a Skill. It uses the HTTP `DELETE` method, and the Skill to remove is named in the URL path:

```
DELETE /v1/skills/{skill_id}
```

The `{skill_id}` placeholder is replaced with the unique identifier of the Skill being deleted. On success, the Claude API responds with a `DeletedSkill` object whose `type` is `"skill_deleted"`.